**Need Claude's token counts and finish status as bash variables, not just printed. Syntax?**

Wrap each `jq` call in command substitution. Assuming `response` contains the JSON from a non-streaming Claude Messages API request:

```bash
input_tokens=$(echo "$response" | jq -r '.usage.input_tokens')
output_tokens=$(echo "$response" | jq -r '.usage.output_tokens')
stop_reason=$(echo "$response" | jq -r '.stop_reason')
```

Both token counts are nested under the `usage` object, whereas the finish status, named `stop_reason`, is a top-level field. That last variable is the one a tool-use loop reads. Keep `-r` on it so that the variable holds the bare value without JSON quote characters around it.